**Q: Doesn't the Small Business plugin's inbox-manager write a polite "no thanks" to cold sales pitches for me to approve?**

It is told not to. The inbox-manager skill in Anthropic's Small Business plugin instructs Claude to file cold sales pitches under "Handled," the bucket for mail like receipts and newsletters that is reported as a count by category. The skill says not to draft a reply to a pitch and not to surface it to the owner. The triage rules give the reasoning: business owners get dozens of these emails, and every one that is surfaced costs credibility.